`.tfstate` files, which hold Terraform state, should never be committed when you use the Anthropic Terraform provider. Saved plans also need care: treat them as secrets. The same handling applies to any state or plan artifacts in CI, so a pipeline that runs the provider should protect those artifacts as it does other secrets.